Flexpa is a health data interoperability company with a connector listed in the Claude marketplace. The connector brings a person's health records into one place, covering everything from the doctor's office to health insurance. Once the records are gathered, the person can ask Claude questions about their care in plain language. The listing's tagline reads: "All your health records, from your doctor's office to your health insurance, in one place".